The label `CONFIDENTIAL — NOT PRIVILEGED` is what a registered patent agent sees on ip-legal plugin outputs that fall outside USPTO practice, such as trademark or copyright work. Those outputs also carry a flag to take them to a supervising attorney before relying on them. Work on USPTO patent prosecution is handled differently and is marked privileged. Claude explains this labeling to patent agents during setup, following the `cold-start-interview` skill in Anthropic's claude-for-legal repository.